Re-fetching the order and matching figures stayed; the second review of the reply went away. That was the edit proposed for an example support-desk prompt whose rule said to "verify twice" by re-fetching the order, re-checking every figure, and reviewing the reply again. The replacement reads:

```text
Before submitting a refund or an escalation, re-fetch the order and confirm
every figure in your reply matches the fresh lookup.
```

Nothing changed in the quality bar, the tone requirement or the refund window. The edit came from `/claude-api prompt-audit` in Claude Code.